A QA tester named Aiko receives two files from a Zoom recording bot, `video.yuv` and `audio.pcm`, and is asked to check them. She wonders what a player needs in order to read them.

Raw YUV (video) and PCM (audio) files captured with the Zoom Meeting SDK for Linux have no headers. The files hold only media data, so the format must be specified explicitly whenever they are played with ffplay or converted with ffmpeg. The Zoom plugin's Linux guide does this with command-line flags:

```bash
ffplay -video_size 640x360 -pixel_format yuv420p -f rawvideo video.yuv
ffplay -f s16le -ar 32000 -ac 1 audio.pcm
```

The video flags state the frame dimensions, pixel format and raw input type. The audio flags state the sample format, sample rate and channel count. Conversions with ffmpeg need the same format flags.